**Q: ticket-analyzer example agent: which model, which tools, and what is it for?**

The `ticket-analyzer` agent belongs to the `engineering-workflow` template plugin in the create-cowork-plugin skill of Anthropic's knowledge-work-plugins repository. It names no specific model; its `model` field is set to `inherit`. The `color` field is `cyan`, and the `tools` field lists two tools, `Read` and `Grep`:

```markdown
model: inherit
color: cyan
tools: ["Read", "Grep"]
```

As for its purpose, the agent's `description` begins: "Use this agent when the user needs to analyze tickets, triage incoming issues, or prioritize a backlog." All of these settings sit in the frontmatter of `agents/ticket-analyzer.md`.